A code-review service lets each customer pick a Claude model from a menu. The team now wants customers to pay from their own Claude organizations and has to check which menu entries can be billed that way.

Linked billing, in beta on the Claude API, bills requests to a customer's organization after the customer approves the developer's OAuth app. It supports these models:

- Fable: claude-fable-5-2, claude-fable-5-1, claude-fable-5
- Mythos: claude-mythos-5-2, claude-mythos-5-1, claude-mythos-5, claude-mythos-preview
- Opus: claude-opus-5-6, claude-opus-5-5, claude-opus-5, claude-opus-4-8, claude-opus-4-7, claude-opus-4-6, claude-opus-4-5-20251101
- Sonnet: claude-sonnet-5-6, claude-sonnet-5-5, claude-sonnet-5, claude-sonnet-4-6
- Haiku: claude-haiku-5-5, claude-haiku-4-5-20251001

The team compares its menu with this list and offers linked customers the models that appear on it. Two entries carry a date in the ID, claude-haiku-4-5-20251001 and claude-opus-4-5-20251101, and the comparison should use those exact strings.